**QuickBooks and Xero in the month-end-prep skill: what changes**

The month-end-prep skill in Anthropic's Small Business plugin has a reconciliation reference for each of two ledgers: quickbooks-reconcile.md and its sibling, xero-reconcile.md. The close sequence and the resulting packet are shared. The reads and the "needs attention" signal are not, since Xero models its data differently.

| Topic | QuickBooks path | Xero path |
|---|---|---|
| Needs attention | Categories such as "Uncategorized Expense" and "Ask My Accountant" | Bank lines still unreconciled at month end |
| Split transactions | "group by `TxnID` before comparing" | "compare documents, never lines" |

**Attention signal.** Xero demands an account code at the moment a bank line is reconciled, so the QuickBooks categories above do not arise. The equivalent is money that moved but has not been matched to a bill, an invoice, or a spend/receive transaction.

**Duplicates.** Step 4 on a Xero ledger examines bills and invoices instead of bank lines. A bill keyed in twice exists as two `AUTHORISED` (approved, unpaid) documents, and no bank line appears until one of them is paid, so a bank-side scan would miss it. Suspected pairs are presented to the owner exactly as on the QuickBooks path.

**Splits.** A Xero bill with several line items is a single document whose `line_item_cardinality` (its number of lines) is above 1. Two lines on the same bill are never a duplicate pair.

**Receipts.** Ahead of the Step 5 folder scan, Claude reads `has_attachments` on each Xero expense document above the attention threshold. A true value is recorded as "receipt on file (Xero)". A false value leads to the folder scan and then to asking the owner. The two paths meet on spend-money transactions, which are payments made straight from the bank feed with no bill behind them. These have no document to attach to and are handled like a QuickBooks expense with no attachment.